**Q: The Linear bridge quickstart for Claude Managed Agents wraps issue text in tags, so prompt injection is handled, yes?**

Only partly. In the `managed-agents/linear` quickstart, the prompt is the issue's title, description and comments, which anyone with access to the Linear workspace can write. That makes it untrusted input. `src/agent.ts` wraps each piece in a tag such as `<linear_issue_description>`, and the agent's system prompt tells it to treat tagged text as data. According to the quickstart's `skill.md`, this lowers the odds that an injected instruction is followed but does not remove them, so a hostile issue still has to be planned for.